**Briefing: how Pacific Community Ventures works beyond its own lending**

**Subject.** Pacific Community Ventures (PCV), a community development financial institution (CDFI), directs part of its data and research work at other organizations. Chief Data Officer Sachi Shenoy and CEO and President Bulbul Gupta described that work to Anthropic in June 2026.

**The program.** Shenoy oversees the Radiant Data Hub, whose mission is to augment the data and AI capabilities of other mission-driven investors. Peer CDFIs are its focus, though PCV is open to others doing similar, mission-aligned work.

**An example.** Shenoy pointed to Sheconomy. Janine, its founder, wanted a model of the present-day world under one assumption: that in 1925 women had earned just as much as men and held equal representation in the economy and politics. With Claude's help, PCV tied historical economics research together into the data-backed headlines behind Sheconomy's national campaign.

**The campaign's aim.** Gupta said the campaign seeks to get people who have never seen themselves as investors, particularly women, to reimagine what the world could look like if they used the economic power they already have. She offered two figures: women's share of U.S. assets reached 51% in 2017, a first in the country's history, and a $53 trillion wealth transfer from boomers to Gen X and millennials is putting more under women's control. Janine also runs a national network called Invest for Better, Gupta noted.

**Other audiences.** PCV's research on small businesses is meant to have what Gupta called an "amplifier effect." PCV wants to offer owners a feedback loop, with consent from both owners and workers, and then use research-driven insights to shape capital providers, technical assistance providers, policy makers and other funders.